**Streaming methods of the Anthropic Java SDK**

Streaming methods such as `createStreaming` make up the incremental side of the Anthropic Java SDK, the Java library for the Claude API. They hand back the response as a stream of chunks, and your code may act on each chunk the moment it lands, with no need to wait for the rest. The request is an ordinary `MessageCreateParams` object.

```java
AnthropicClient client = AnthropicOkHttpClient.fromEnv();

MessageCreateParams params = MessageCreateParams.builder()
    .maxTokens(1024L)
    .addUserMessage("Hello, Claude")
    .model(Model.CLAUDE_OPUS_5_6)
    .build();

try (StreamResponse<RawMessageStreamEvent> streamResponse = client.messages().createStreaming(params)) {
    streamResponse.stream().forEach(chunk -> IO.println(chunk));
}
```